A social media manager wants a web page showing how her creator campaigns are tracking against this quarter's goals, refreshed every day. She has no front-end developer and does not write JavaScript.

Matt Brown, Zapier's Senior Manager of Influencer Marketing, built such a page with Claude Cowork, as he described in Anthropic's Zapier Q&A. His live influencer marketing dashboard is hosted on GitHub Pages and visualizes reach, views, clicks and conversions against quarterly goals, updated daily. Brown said Claude handled the end-to-end development: chart design, JavaScript and HTML code generation, layout decisions and debugging. His own part was a tight loop inside Cowork in which he reviewed outputs, requested changes, and confirmed each iteration before deployment. The social media manager could divide the work the same way, with Claude writing the code and her approving each version.